# Configuration review: addresses for a Claude Tag authorization server

A colleague drafted these values for an authorization server connection, through which Claude exchanges its identity token for an access token from the team's OAuth 2.0 server. The connection will be made on Claude Tag's **Federated agent access** page.

| Field | Draft value |
|---|---|
| **Token endpoint** | `https://api.example.com/token` |
| **Issuer URL** | the address of the team's connected gateway |
| **Allowed API hosts** | `api.example.com` |

**Comment on the token endpoint.** This will fail with "The allowed hosts can't include the token endpoint's host". The allowed hosts entry covers the host that serves the endpoint, and the address has no folder of its own. A wildcard entry that covers the host triggers the same message. There are two ways out: move the endpoint to a host apart from the APIs, such as `auth.example.com`, or use an address with its own folder, the way `https://auth.example.com/oauth2/token` has `/oauth2`.

**Comment on the issuer.** A gateway is the connection type where your own service verifies the identity token. When either the token endpoint or the **Issuer URL** matches the address of a gateway connected in one of the organization's bundles, the console shows "That address is already connected as a gateway. Enter your authorization server's own addresses, or remove the gateway first." Since the team still uses that gateway, enter the server's own address instead. If the gateway were no longer wanted, its connection could be deleted from its bundle first.

**Suggestion.** **Issuer URL** may simply stay blank, and then the token endpoint serves as the audience. If you do fill it in, the value has to be an HTTPS URL on the token endpoint's host.

**Revised draft:** token endpoint `https://auth.example.com/oauth2/token`, **Issuer URL** empty, allowed host `api.example.com`.